**Code execution tool errors: what do they look like in the response?**

They arrive inside the tool result block. When a call to the Claude API's code execution tool hits a tool error, the block's `content` holds an object with an error type and an `error_code` string naming the problem. For the Bash sub-tool, the outer block is still `bash_code_execution_tool_result`, and the inner type is `bash_code_execution_tool_result_error`:

```json
{
  "type": "bash_code_execution_tool_result",
  "tool_use_id": "srvtoolu_01VfmxgZ46TiHbmXgy928hQR",
  "content": {
    "type": "bash_code_execution_tool_result_error",
    "error_code": "unavailable"
  }
}
```

Check the inner `type` first, then read `error_code`. In this example, `unavailable` means the tool is temporarily unavailable. A normal Bash result would show `bash_code_execution_result` in that inner position.